`claude-lock.json` is the lockfile in which `ant apply` records the agent and environment IDs for the Slack × Claude Managed Agents quickstart. The anthropics/claude-quickstarts repository ignores this file, since every reader creates their own resources. The quickstart's README gives the opposite advice for other settings: "In a project of your own, commit it."